**Questions teams ask before bringing a Google Cloud KMS key to Claude**

*What does the setup consist of?*
A customer-managed encryption key (CMEK) is a key that your own organization creates and holds, in this case in Google Cloud KMS. Three stages follow one another: you create the key, you give Anthropic access to it, and you put it to use in Claude Platform, Claude Enterprise, or Claude Models on Google Cloud (Anthropic managed).

*Can an assistant handle it?*
Claude Code can set up the feature when given this prompt:

```text
/claude-api help me configure a customer-managed encryption key with Google Cloud KMS
```

*What has to be true of my Anthropic organization first?*
CMEK must be turned on for the organization. The Compliance API must be on as well, and Anthropic must have approved the organization for Access Transparency.

*Which role do I need in Claude?*
That depends on the product. Claude Platform calls for an Organization Admin, and Claude Enterprise calls for an Owner or Primary Owner. Claude Models on Google Cloud (Anthropic managed) follows the Claude Platform prerequisites along with those that name no product, with two differences: the `roles/claude.admin` IAM role takes the place of Organization Admin, and you open the Claude Console from Google Cloud.

*Does my existing workspace data move to my key?*
No. On Claude Platform, data that already exists stays under Anthropic's key. The workspace has to be one that retains data, and a new workspace is the ideal choice for that reason.

*Does Claude Enterprise work the same afterward?*
Not entirely. Some Claude Enterprise features turn off or change under CMEK, and you should know which ones before starting.